Dana teaches evening classes for entrepreneurs at a community college and is redesigning her technology unit. She is unsure whether to lecture about AI or have students build something, and she is looking for a format that has been tried with real owners.

Anthropic's Claude SMB Tour used both. Each stop paired AI fluency training with a hands-on Claude Cowork session in which roughly 100 business owners opened their laptops and automated something real in their own business. The workshops were free and lasted half a day. More than 1,000 small business owners and operators attended in total. Lina Ochman, Anthropic's Head of U.S. SMB, reported these figures on September 10, 2026, and wrote that most attendees came to learn a new approach to AI fluency and pick up a tangible AI workflow, and many left with a community of peers.